A recruiter at a logistics company is sent a link to a 28-minute read about an AI tool. Before giving it half an hour, she wants to know whether it was written with someone like her in mind.

The document is Anthropic's Claude Cowork product guide, and recruiters are among the readers it names. Its stated audience is analysts, PMs, operators, researchers, marketers, recruiters, and "anyone else whose day is spent moving information between systems."

That last phrase gives a test for people whose job title is missing from the list: if most of the day goes to carrying information from one system to another, the guide is addressed to them. Its subject, Claude Cowork, is a version of Claude that reads and writes files on the user's computer, uses connected work apps, and runs multi-step tasks on the user's behalf.